**`cmek_key_disabled`, `cmek_key_network_blocked`, `cmek_key_unreachable`: what's the difference?**

All three are errors that a Claude Messages API request can return in a workspace that uses a customer-managed encryption key (CMEK). They fall into two meanings for that workspace:

| Error | Meaning |
| --- | --- |
| `cmek_key_disabled` | Your key management service (KMS) refuses Anthropic. |
| `cmek_key_network_blocked` | Your KMS refuses Anthropic. |
| `cmek_key_unreachable` | Anthropic can't reach your KMS. |

Despite its name, `cmek_key_network_blocked` belongs with the refusals, and only `cmek_key_unreachable` means that Anthropic couldn't reach the KMS. Alert on all three even if you use organization webhooks (beta), since a KMS outage or timeout might produce no encryption key event.